An IT administrator at an architecture practice, Gareth, gets a 400 back when he tries to remove a key configuration from the firm's Anthropic organization. His monitoring labels every 400 from that script as "bad input", and he wants to tell whether this failure has a more exact name.

He is calling Delete External Key, the beta organization endpoint of the Claude API at `DELETE /v1/organizations/external_keys/{external_key_id}`. One of its listed error codes is `external_key_in_workspace_policy`, which comes with HTTP status 400. The code appears as the value of `error.details.error_code` in the response body, so Gareth should look there and match on that exact string.

The status alone doesn't identify it, because the endpoint can also return the general HTTP errors that any method can. Gareth should also keep in mind that the Claude API rejects this deletion if any workspace still references the config.